Every time a conference speaker arranges a trip, she repeats the same wishes: an aisle seat, one airline she trusts, one hotel chain she likes. She would rather state them a single time. The Otto Travel plugin for Claude, which plans, books and manages business travel, lists a feature called "Remembers how you travel" that does this. According to its Claude marketplace listing, the traveler tells Otto a seat, cabin, airline or hotel brand once, and Otto saves those choices for future searches. So the speaker tells Otto in the conversation that she wants the aisle and names her airline and hotel brand, and the choices are kept for the next time she searches. The plugin's tools include `read_preferences` and `write_preference`.